Whether a machine can get a native Claude Code binary comes down to whether it matches one of eight published targets. macOS has two, `darwin-x64` and `darwin-arm64`. Windows also has two, `win32-x64` and `win32-arm64`. Linux has four: `linux-x64` and `linux-arm64`, plus the musl variants `linux-x64-musl` and `linux-arm64-musl`. On anything else Claude Code ships no binary, so an npm install has no platform package to download there.